A sailing-forecast app sends Claude Sonnet 5.5 an animated radar loop and asks where the squall line is now. The answers always describe the oldest position in the loop, never the latest.

The cause is how the Claude API handles the format: it uses only the first frame of an animated GIF. The later frames, and any movement between them, never reach the model. To ask about the current position, export the newest frame as a still image, such as a PNG, and send that.

When the first frame is the right one, converting it loses nothing. In Anthropic's Claude Sonnet 5.5 cache-duration runs on September 24, 2026, the job's one animated GIF was replaced by a PNG of its first frame, and the two counted as the same number of input tokens.